The deploy script for a sports-league scheduling tool creates the lead agent before its helpers exist, planning to fill in the helper list afterward. That first request comes back with a 400.

The rejected `multiagent` block in this Claude Managed Agents (beta, header `anthropic-beta: managed-agents-2026-04-01`) CreateAgent request has type `multiagent_20261001`, with `subagents` enabled, `inline_agents` set to `{"type": "disabled"}` and an empty `predefined_agents` list. Disabling `inline_agents` with an empty list is a 400, on enabled `workflows` just as on enabled `subagents`.

One fix is to create the helpers first and name at least one:

```json
"multiagent": {
  "type": "multiagent_20261001",
  "subagents": {
    "type": "enabled",
    "predefined_agents": ["agent_abc123"],
    "inline_agents": { "type": "disabled" }
  }
}
```

The other is to leave `inline_agents` out of the first request. When it isn't specified it defaults to enabled, so the failing combination no longer arises.